Logs from a support-desk assistant show that it asks the same server what it can do before every single message. Elena, who runs the platform, wants to cut the repeated traffic but does not know how long an answer stays good.

In the Model Context Protocol (MCP), version `2026-07-28`, the server supplies that hint. A `tools/list` result is marked `"resultType": "complete"` and carries two caching fields, shown in this excerpt:

```json
{
  "resultType": "complete",
  "ttlMs": 300000,
  "cacheScope": "public"
}
```

`ttlMs` is a freshness hint in milliseconds, so `300000` means that this tool list can be cached for five minutes. `cacheScope` indicates who may reuse the response. Elena's team can read both values from each result when building a cache. The full rules are defined by the caching utility in the MCP specification.